A `user.interrupt` with no `session_thread_id` applies to every non-archived thread of a multiagent Claude Managed Agents session. The primary thread is among those interrupted, but it is not the only one. This TypeScript SDK call is the untargeted form:

```ts
await client.beta.sessions.events.send(sessionId, {
  events: [{ type: 'user.interrupt' }],
});
```

One exception applies: while all threads are paused at the session's budget cap, the interrupt is accepted and ignored.